`GET /v1/organizations/plugins/{plugin_id}/versions/{version}/content` belongs to the Plugins API, which only Claude Enterprise organizations can use. It downloads the files of one plugin version, meaning the immutable snapshot created by a single upload. The response body is the stored `.zip` archive, sent with `Content-Type: application/zip`. Calling it requires an Enterprise Admin API key that has the `read:plugins` scope.